Whether an organization can start using a Claude model depends on the model's stage. New adopters are accepted only in the `active` stage, where no retirement is scheduled. Once a model is `deprecated`, retirement lies ahead and only organizations that already have access can keep calling it. After it is `retired`, any inference request naming it fails, though the catalogue keeps the entry as a historical record of the retirement. The Anthropic Terraform provider reports this stage in the `model_lifecycle` attribute of each item in its `anthropic_models` data source.